No URL exists for the tool server in a makerspace's laser-cutter queue: it is launched as a command and communicates over standard input and output. A volunteer wants Claude to answer questions about waiting jobs.

The MCP connector's `mcp_servers` parameter is for remote Model Context Protocol (MCP) servers reachable by URL. A local stdio server calls for the Anthropic Python SDK's client-side MCP helpers, installed with `pip install "anthropic[mcp]"` on Python 3.10 or later. The program opens the stdio connection and a session, initializes it, lists the tools, converts each with `async_mcp_tool`, and awaits the beta tool runner, which executes tools automatically. All of it happens inside both `async with` blocks:

```python
from anthropic.lib.tools.mcp import async_mcp_tool
from mcp import ClientSession
from mcp.client.stdio import StdioServerParameters, stdio_client

client = AsyncAnthropic()


async def main() -> None:
    server_params = StdioServerParameters(command="mcp-server")
    async with stdio_client(server_params) as (read, write):
        async with ClientSession(read, write) as mcp_client:
            await mcp_client.initialize()
            tools_result = await mcp_client.list_tools()
            runner = client.beta.messages.tool_runner(
                model="claude-opus-5-6",
                max_tokens=1024,
                messages=[{"role": "user", "content": "Which job is next?"}],
                tools=[async_mcp_tool(tool, mcp_client) for tool in tools_result.tools],
            )
            final_message = await runner.until_done()
            print(final_message)


asyncio.run(main())
```